**Scheduled Cowork tasks while every device is off**

A long-haul flight attendant has set Claude Cowork to carry out a task at a fixed time. At that hour he will be over the Pacific, with his phone in airplane mode and his laptop switched off at home. He asks whether he has to leave something powered on and connected.

He does not, provided he has Claude Cowork's remote sessions, which are in beta. A scheduled task is one set to run at a chosen time, and Anthropic's changelog entry of July 7, 2026 states: "Scheduled tasks run even when none of your devices is online." The reason is that the sessions run remotely.

Because sessions and their files are saved to his Claude account, he can pick them up on any device after landing. Anthropic said the Max plan would get the rollout first.